"Microsoft Foundry" alone does not settle which models support compaction and preserved thinking, the beta in which thinking in kept turns can stay valid after the API summarizes older messages. Microsoft Foundry (hosted on Anthropic) shares the Claude API's nine-model list, including both Fable versions, both Mythos versions and Claude Opus 5.6. Microsoft Foundry (hosted on Azure) has its own list of four: Claude Opus 5.5, Claude Sonnet 5.6, Claude Sonnet 5.5 and Claude Haiku 5.5. Each option offers the feature through the Messages API.